One hit on a clean claim is enough to reject a candidate detector in Anthropic's anthropics/healthcare fraud-detection skill. During the step that proposes new detectors, the candidate's SQL predicate is run over the corpus's clean claims, and PROPOSE-DETECTORS.md states the rule as "≥1 hit → reject". This test is gate 3 of the five scrutiny gates, the false-positive sweep.